Who ran a session, where it belongs and when it was active can all be read from one record in the Claude Compliance API's List local sessions response (`GET /v1/compliance/apps/sessions/local`). In the example record, the person appears under `user`, an object with `id` and `email_address`. The child organization is in `organization_uuid`, the workspace in `workspace_id`, and the product in `product_surface`. The first and last retained inference calls are timed by `created_at` and `updated_at`, and the session's own identifier is `id`. The remaining field, `type`, labels the record `"compliance_local_session"`.